# Automatic plugin updates stop when non-essential telemetry is off

For automatic plugin updates in local Code sessions, Claude Code requests Anthropic's list of plugins. In Claude Desktop on third-party (3P), turning off non-essential telemetry (product-usage analytics) by setting `disableNonessentialTelemetry` to `true` ends those requests, and the automatic updates end with them. There is one exception: updates don't stop for a user who sets the Claude Code variable `FORCE_AUTOUPDATE_PLUGINS`.